A staff scientist drafting a new project wants to learn how earlier groups in her field decided what to commit to and what to leave open. Phase 9, the Literature Reality Check, of the Parameter Fixation Strategy reference in Anthropic's bio-research plugin uses PubMed for three searches on parameter fixation, the choice of which project elements stay fixed and which float.

Search 1 covers successful projects in her area: what they fixed, what they let float, and whether they pivoted from their initial choices. Search 2 covers failed or stalled projects, often found in discussion sections or preprints, asking whether they over-constrained and which parameters trapped them. Search 3 covers method papers: how technology developers chose applications, and whether they fixed the tool and let applications emerge.

The phase closes by asking her which specific papers should be analyzed for parameter lessons.